**Q: I want to hide some CLAUDE.md files just for me, without changing things for my teammates. Which file?**

Put the `claudeMdExcludes` setting, which skips CLAUDE.md files matching its patterns, in `.claude/settings.local.json`. That is the place for personal exclusions in Claude Code:

```json
{
  "claudeMdExcludes": [
    "**/packages/web/**"
  ]
}
```

Watch the gitignore status of that file. When Claude Code itself saves a setting into `.claude/settings.local.json`, it adds the file to your global gitignore. If you create the file by hand, as you would when pasting in the snippet above, add `.claude/settings.local.json` to your gitignore yourself.